A warehouse software team gave Claude both desktop control and a custom stock lookup tool. Their Python loop passes everything in the response to the mouse-and-keyboard code, which chokes on text blocks and on lookup calls.

The computer use tool on the Claude API (`computer_toolset_20260801`) labels its calls. Each is a `tool_use` block that carries `"toolset_name": "computer"`. To pick them out, iterate over `response.content` and handle only blocks that meet both conditions:

```python
for block in response.content:
    if block.type != "tool_use" or block.toolset_name != "computer":
        continue
    output = handle_computer_action(block.name, block.input)
```

Here `handle_computer_action` is the team's own function that performs a desktop action. Calls to any other declared tool, such as the stock lookup, are routed separately to their own code. Checking `toolset_name` matters even more if the team later adds the browser use tool, since both toolsets have members named `screenshot` and `key`.